The open-source `claude-api` skill responds to what a developer asks for, not only to what the code contains. A request to build, debug, or optimize something with the Claude API, an Anthropic SDK, or Claude Managed Agents (beta) activates this Agent Skill automatically, and Claude then works from its reference material. General programming tasks leave it inactive, and so does ML or data-science work.